**I can read `data/tls.key` fine from my own shell, yet the proxy container for our Claude Platform MCP tunnel says it can't open it. Why the difference?**

The container doesn't run as root, and the key file has mode `0600`. That combination makes the proxy exit with `open /data/tls.key: permission denied`, even though the file opens without trouble for you. Change the mode so that the non-root proxy process can read the key:

```bash
chmod 644 data/tls.key
```

The path in the error message, `/data/tls.key`, starts with a slash, while the command uses the relative path `data/tls.key`. MCP tunnels on Claude Platform are in research preview.